Jackie Bow, technical lead for Anthropic's Detection Platform Engineering team, described a debate from the early development of CLUE (Claude Looks Up Evidence), the team's detection and response platform. The question was how much to constrain Claude's investigation paths. In her words: "The SOAR-era instinct said: build playbooks, define every step, make the process deterministic."